**Q: We run Claude Code through Bedrock. Can entries in the model picker point at our own inference profiles? Also, is Opus 4.1 still the default Opus there?**

Claude Code 2.1.73, released March 11, 2026, dealt with both.

It added the `modelOverrides` setting, which maps model picker entries to custom provider model IDs. Bedrock inference profile ARNs were the example given for such IDs, so this is the setting that fits your case.

The same release also replaced the default you remember. It changed the default Opus model from Opus 4.1 to Opus 4.6, and the change applied to three providers: Bedrock, Vertex, and Microsoft Foundry.